**A common slip when looping from workspaces to channels**

A script that iterates over workspaces from the Claude Tag API (a beta for Claude Enterprise organizations) may pass along each `slws_` ID to fetch channels. That is the wrong identifier for List Slack Channels. The call needs the ID that Slack itself assigned, a value like `T01ABCD2EFG`. C# and Go expose it as `Slack.WorkspaceID`, PHP as `slack.workspaceID`, Java as `slack.workspaceId`, and the underlying field is `slack.workspace_id`.